The documented example for `anthropic_beta_claude_tag_slack_workspace`, a resource of the Anthropic Terraform provider, passes a Slack workspace identifier in `id` and a `settings` object with two entries. It sets `enabled` to `true` and gives Claude the instructions "Keep replies short." The sample identifier starts with `slws_`, as workspace identifiers do.

```terraform
resource "anthropic_beta_claude_tag_slack_workspace" "example_beta_claude_tag_slack_workspace" {
  id = "slws_01Hq8TzW5mKc2YbX7vNd4RfJ"
  settings = {
    enabled      = true
    instructions = "Keep replies short."
  }
}
```